A beta header opens up experimental features and new model capabilities while they are not yet part of the standard Claude API. One example is `task-budgets-2026-03-13`, the header for task budgets, which let select models such as Claude Opus 5.6 pace an agentic loop against an advisory token allowance. The Python SDK accepts the value in the `betas` argument of a call such as `client.beta.messages.stream`:

```python
betas=["task-budgets-2026-03-13"]
```